Keeping a whole organization's model processing inside the United States takes a single switch on a usage-based Claude Enterprise plan: the toggle labeled "US-only inference". Turning it on affects the entire organization. The new state is expected to apply right away, but how quickly it does can vary with the Claude app a member is using, so a delay is possible.